The `international-expansion` skill in Anthropic's employment-legal plugin (claude-for-legal repository) has Claude check whether matter workspaces are enabled. For in-house users they are disabled by default, and practice-level context applies. When they are enabled and no matter is active, Claude is to ask the user to say `practice-level` or run:

```
/employment-legal:matter-workspace switch <slug>
```

Outputs are then written to `~/.claude/plugins/config/claude-for-legal/employment-legal/matters/<matter-slug>/`. Another matter's files are never to be read unless `Cross-matter context` is `on`.